The `zoom-video-sdk-android` skill, part of the partner-built Zoom plugin in Anthropic's `knowledge-work-plugins` repository, lists three items under "Key Sources". The first is Zoom's documentation at https://developers.zoom.us/docs/video-sdk/android/. The second is the API reference at https://marketplacefront.zoom.us/sdk/custom/android/index.html. The third, labeled "Broader guide", is `../SKILL.md`, the skill file one directory above the Android skill's own folder.